**Q: What writing style does the ip-legal infringement triage aim for? Lots of caveats?**

Not in the analysis. The infringement-triage skill in Anthropic's claude-for-legal repository prescribes a tone that is "Factor-by-factor, flag-by-flag. No hedging prose." Scope is handled once, by the guardrail at the top of the memo, which says the output is a triage and not a finding of infringement or non-infringement. In the skill's words, that guardrail "does the scope work; the analysis does the analysis."

The stated aim is that a lawyer leaves the output knowing exactly which factors are flagged, which defenses apply, and what to do next to either assert or stand down.